**The global endpoint on Google Cloud (Google managed)**

The global endpoint is the recommended endpoint type for Claude Models on Google Cloud (Google managed). Its region value is `"global"` and its host is `aiplatform.googleapis.com`. Requests sent to it go to any region with available capacity. It suits workloads that want maximum availability and whose data residency, meaning the geography where requests are handled, is flexible. The other two types, multi-region and regional, limit where requests can go.